The `meeting-sdk/linux` skill in the partner-built Zoom plugin (anthropics/knowledge-work-plugins) gives two package lists as development dependencies for the Zoom Meeting SDK for Linux. Ubuntu installs its list with `apt-get install -y`, and CentOS installs a shorter one with `yum install -y`. Both lists include cmake and pulseaudio, while the GLib, curl and xcb packages carry different names on each distribution.

```bash
# Ubuntu
apt-get install -y build-essential cmake \
    libx11-xcb1 libxcb-xfixes0 libxcb-shape0 libxcb-shm0 \
    libxcb-randr0 libxcb-image0 libxcb-keysyms1 libxcb-xtest0 \
    libglib2.0-dev libcurl4-openssl-dev pulseaudio

# CentOS
yum install -y cmake gcc gcc-c++ \
    libxcb-devel xcb-util-image xcb-util-keysyms \
    glib2-devel libcurl-devel pulseaudio
```